A food-truck owner's nephew has a month of sales in `data.csv` and wants an agent to work out which street corners pay best. He has already created an agent and an environment in Claude Managed Agents (beta), and he needs the shortest Python path from the spreadsheet to a session that can read it.

Two calls do it. The first uploads the file through the Files API, and the second creates the session with that file mounted in its sandbox:

```python
file = client.files.upload(file=Path("data.csv"))

session = client.beta.sessions.create(
    agent=agent.id,
    environment_id=environment.id,
    resources=[
        {
            "type": "file",
            "file_id": file.id,
            "mount_path": "/data.csv",
        },
    ],
)
```

The upload comes first because the resource entry needs `file.id`. With this `mount_path`, the agent finds the sales figures at `/mnt/session/uploads/data.csv`. This pattern does not apply on Amazon Bedrock, where sessions get files without the Files API.